`SetBulletedList(start, end)`, `SetNumberedList(start, end)` and `SetQuotePosition(start, end)` are methods of `IChatMsgInfoBuilder`, the builder that composes chat messages in the Zoom Windows Meeting SDK. The first applies a bulleted list style to the given range, the second applies a numbered list style, and the third applies quote style. They appear in the methods reference of the Windows chat example in the partner-built Zoom plugin, which lives in Anthropic's knowledge-work-plugins GitHub repository.

```
SetBulletedList(start, end)
SetNumberedList(start, end)
SetQuotePosition(start, end)
```